One hour and 24 hours are the two durations to plan around when submitting Claude requests for asynchronous processing. The first covers the usual outcome, since most batches are done within an hour. The second is the upper bound on processing time. Both figures describe the Claude Message Batches API, served at `POST /v1/messages/batches`.